# How `/hookify` Saves and Confirms Rule Files

The last step of the `/hookify` command, part of the hookify plugin in anthropics/claude-plugins-official, puts the rules on disk. A rule is a markdown file that names a pattern to watch for and a message to show. The command marks one requirement as important: the files go in the project's `.claude/` folder and not in the plugin directory. The base path is the current working directory, the place where Claude Code was started.

Claude is told to proceed as follows.

1. Check whether `.claude/` exists in the current working directory. If it does not, create it:

   ```bash
   mkdir -p .claude
   ```

2. Create each rule with the Write tool at the relative path `.claude/hookify.{name}.local.md`. That path should resolve to the project's folder.

3. Show the user which files were created and what each rule triggers on, as in this sample summary:

   ```
   Created 3 hookify rules:
   - .claude/hookify.dangerous-rm.local.md
   - .claude/hookify.console-log.local.md
   - .claude/hookify.sensitive-files.local.md

   These rules will trigger on:
   - dangerous-rm: Bash commands matching "rm -rf"
   - console-log: Edits adding console.log statements
   - sensitive-files: Edits to .env or credentials files
   ```

4. List the files to verify that they were created in the correct location.

5. Tell the user: "Rules are active immediately - no restart needed!"

The final message holds because of how the plugin reads its rules. Its hooks are already loaded in the session, and they pick up the new files on the next tool use.